`display: "omitted"` in the Claude API `thinking` parameter makes each `thinking` content block come back with an empty `thinking` field. Claude 4.7 and later models use it by default, and so does Claude Mythos Preview. The empty field is no reason to drop the block: it must still be passed back to the API. Sending the response's whole `content` array, unchanged, as the `assistant` message keeps the block in place. The explicit setting for adaptive thinking is:

```json
{"type": "adaptive", "display": "omitted"}
```